# How to run the enforce-voice command in Brand Voice

Brand Voice is Tribe AI's plugin for Claude Cowork, and its `/brand-voice:enforce-voice` command applies your brand guidelines to content creation. A run goes as follows from your side.

1. **Select a working folder for the session.** The command makes this check its mandatory first step: Claude is told to verify the folder before loading guidelines or processing your request. If no folder is selected, the instructions have Claude stop, warn you and wait for your confirmation.

2. **Type the command with your request.** The argument hint is `<content request>`, so the text after the command name describes what you want written.

```
/brand-voice:enforce-voice <content request>
```

3. **Answer the folder warning if it appears.** The warning explains two costs of having no folder. Guidelines saved in a previous session can't be loaded, and guidelines generated in this conversation won't be saved for future sessions. You can select a folder and re-run the command, or say that you want to proceed anyway, in which case the guidelines are usable only in this session.

4. **Supply guidelines if Claude finds none.** When neither the conversation nor the working folder holds guidelines, Claude is directed to ask you for one of three things: run `/brand-voice:discover-brand`, run `/brand-voice:generate-guidelines`, or paste the guidelines directly.

5. **Review the result.** The command has Claude present the content with a brief explanation of the brand choices it made and note any open questions from the guidelines that affect this content. Claude then offers to refine the piece based on your feedback.